**Vaults in a GitHub-enabled Managed Agents session**

A vault is the Claude Managed Agents object that stores credentials, and in GitHub integration it holds the GitHub MCP (Model Context Protocol) credential. With the beta Java SDK API, the vault joins a session through `.addVaultId(vault.id())` on `SessionCreateParams.builder()`. The mounted repository is configured separately: its resource object has an `authorizationToken` of its own.

```java
SessionCreateParams.builder()
    .agent(agent.id())
    .environmentId(environment.id())
    .asyncTools(BetaManagedAgentsSessionAsyncToolsEnabledParams.builder().build())
    .addVaultId(vault.id()) // vault with the GitHub MCP credential
    .addResource(BetaManagedAgentsGitHubRepositoryResourceParams.builder()
        .url("https://github.com/org/repo")
        .mountPath("/workspace/repo")
        .authorizationToken("ghp_your_github_token") // token on the resource
        .build())
    .build()
```